**The `content` array in a response with citations**

The `content` array of a Claude Messages API response holds multiple `text` blocks when citations are enabled on a document. A block that states a supported claim includes a `citations` list pointing to the supporting passage. Connecting text can arrive in a block that has no `citations` field at all. Below, "According to the document, " is uncited, while "the grass is green" is cited.

```json
{
  "content": [
    { "type": "text", "text": "According to the document, " },
    {
      "type": "text",
      "text": "the grass is green",
      "citations": [
        {
          "type": "char_location",
          "cited_text": "The grass is green. ",
          "document_index": 0,
          "document_title": "Example Document",
          "start_char_index": 0,
          "end_char_index": 20
        }
      ]
    }
  ]
}
```